In a non-interactive Claude Code session, `The response above may be incomplete.` is held back for some cut-off responses. When the cut-off response is in the main conversation and contains text but no tool calls, the turn continues from the partial output, and the notice appears only once Claude Code has used up those continuations. Non-interactive sessions include `-p` runs, Agent SDK runs and cloud sessions. Before v2.1.246, Claude Code ended such a turn with the notice on the first cut-off.